Results for a regional dog show are computed from judges' placements and posted to a live board. The developer can't use structured outputs, the Claude API feature that returns schema-matching JSON, so the prompt simply asks Claude Sonnet 5.5 for JSON. Replies often open with paragraphs of arithmetic, and the board's parser crashes.

When JSON is requested only in the prompt, Claude Sonnet 5.5 often works the problem out in the response text and writes the JSON at the end. That JSON usually holds the right answer, but a parser expecting pure JSON fails.

Two things help. Parse the last JSON value in the response instead of the whole text. Also consider `xhigh` effort with adaptive thinking, where the model reasons in its thinking and nearly always returns the JSON alone. Total output tokens stay about the same as at `high`, because the working moves from the text into the thinking.